**Introductory lines for system messages after tool results**

An introductory line at the opening of a system message is the fix Anthropic suggests for one Claude Opus 5.6 problem: the model ignoring a system message that follows tool results. If your application calls the Claude API directly and you see such a message go unheeded, begin the message with an introductory line. The system messages guide covers this pattern.